A managed-agent session (CMA mode) can run headless, with no open Office app and so no live PowerPoint document to edit. When such a session needs to deliver a deck, the result has to be a file artifact: a `.pptx` written to disk. In Anthropic's financial-services repository on GitHub, the market-researcher agent plugin covers this case with a skill called `pptx-author`, defined in `plugins/agent-plugins/market-researcher/skills/pptx-author/SKILL.md`.